**I'm estimating overhead before rolling out the security-guidance plugin in Claude Code. How many extra model calls should I plan for?**

Plan on about one review call for each turn that changes files, plus one deeper review for each commit. A turn is a single round in which you send a message and Claude works and replies.

The commit review is agentic: it reads surrounding code such as callers and sanitizers, so one commit may take several model turns.

Caps limit both. The end-of-turn review covers up to 30 changed files per turn and fires at most three times in a row. Commit and push reviews stop at 20 per rolling hour, and they run only for commits and pushes that Claude makes through its Bash tool.